Priya maintains an MCP server for her logistics team, and she also keeps a shared text file of long instructions that colleagues copy and paste whenever they want Claude to tidy a document. People lose the file, edit it by accident, or give up and type something shorter.

What she needs is a prompt defined inside the MCP server itself. In MCP, prompts are pre-built, high-quality instructions that a server offers to its clients, so a client can use them in place of wording written from scratch. They work like carefully crafted templates. In a Python server, Priya would move each block of text from her file into a function marked with the `@mcp.prompt()` decorator, give it a name and description, and return the instructions as a list of messages.